An accountant runs an AI agent on her work laptop, and it makes a change she did not check. Her manager asks who answers for the result. Jason Clinton, Anthropic's Deputy CISO, places this case at the human-credential end of the agentic identity spectrum in his CISO guide to agentic AI. When an employee uses a chat interface or a personal agent harness like Claude Cowork on their laptop, the person at the keyboard is accountable for the outcome. Clinton says this works the same way as accountability for anything else done with that person's credentials. By that reasoning the accountant is accountable. The opposite end of the spectrum is the system service account, which has no human identity attached.